**Q: We bundled some skills into a plugin and assigned it to a group on our Claude Enterprise plan. Where will those people see them? We originally set the groups up for Cowork, so do I need to redo it for chat?**

No rework is needed: group targeting that you already configured for Claude Cowork carries over to chat with no extra steps. Skills delivered to a group through a plugin appear for that group's members in three places:

- Chat, both on the web and in the "Chat" tab of Claude Desktop
- Claude Cowork
- Claude Code in the terminal, for users who sign in with their Claude account

Members outside the assigned group don't see those skills.